`max_iterations` controls how many rounds of work follow a `user.define_outcome` event in Claude Managed Agents (beta). In each round the harness, the system that runs the session, grades the agent's work against the rubric the developer wrote, and the agent revises until the work passes. The field is optional. Leaving it out gives 3 iterations, and the highest accepted value is 20. This TypeScript event allows five, where `STARTER_RUBRIC` is a string of grading criteria:

```typescript
{
  type: "user.define_outcome",
  description: "Write a competitor-pricing report as report.md",
  rubric: { type: "text", content: STARTER_RUBRIC },
  max_iterations: 5, // optional; default 3, max 20
}
```